**No extra branch is needed for a reply that only calls a tool**

Code that assumes the first content block is always reasoning misreads some replies. In an illustrated run of an inventory agent on `claude-opus-5-6`, the first response to a follow-up question holds just a `tool_use` block, and the reasoning comes once the record is returned. The Python SDK loop copes because it never relies on position:

```python
for block in response.content:
    match block.type:
        case "thinking" if block.thinking:
            print(f"[thinking] {block.thinking}")
        case "tool_use":
            print(f"[tool_use] {block.input['id']}")
messages.append({"role": "assistant", "content": response.content})
```

The optional thinking block is a trait of adaptive thinking on the Claude API.